Work in progress halts, unsaved output is lost, and there is no way to get the session back: these are the effects that Anthropic warns of when an Enterprise organization deletes a Claude Tag session. The warning accompanied the December 4, 2026 announcement that such organizations can delete Claude Tag sessions along with their transcripts.